A hand-written parser in a radio station's teleprompter app prints nothing, even though data from Claude is clearly flowing in. The code looks for a top-level `text` field in each event.

The words sit one level deeper. When the Claude Messages API streams a response as Server-Sent Events (requested with `"stream": true`), generated text arrives in `content_block_delta` events. Each has the `index` of its content block and a `delta` object of type `text_delta`, and the words are in `delta.text`. A `content_block_stop` event with the same `index` closes that block.

```
event: content_block_delta
data: {"type":"content_block_delta","index":0,"delta":{"type":"text_delta","text":"Hello"}}

event: content_block_stop
data: {"type":"content_block_stop","index":0}
```

The fix is to append `delta.text` to the teleprompter's buffer for that `index` on each delta event, and to treat the buffer as complete when the matching stop event arrives.